**My older script sends `anthropic-beta: ce-plugins-2026-09-01` when it sets plugin installation settings. That header is mandatory, isn't it?**

It isn't. Set Plugin Installation Setting (`POST /v1/organizations/plugins/{plugin_id}/installation_settings/{target}`), part of the Plugins API for Claude Enterprise organizations, accepts the `anthropic-beta: ce-plugins-2026-09-01` header but doesn't require it, so your script can keep sending it. If you drop it, one condition applies: a request without that beta header must send `anthropic-version`. In curl, for example:

```bash
-H 'anthropic-version: 2026-10-21'
```

So each request needs at least one of the two headers, either the beta header or `anthropic-version`.